Connecting Claude to providers such as FactSet, PitchBook, Morningstar, Moody's, LSEG, S&P Global, Daloopa, Aiera, MT Newswires, Chronograph, or Egnyte may call for a separate subscription or API key from the provider in question, which can supply the details. The MCP connectors for these third-party financial data providers ship in one place within Anthropic's financial services plugins: the financial analysis core plugin.